A developer may have many files that each need analysis code run on them, a big document collection to verify against up-to-date sources, or a dataset to fill out with details found on the web. These are typical jobs for one approach on the Claude API: batch requests that use server tools, which the API executes itself and all of which work in batches.